A tenant administrator for Claude for Government notices that a cross-organization cost report covers the parks and transit organizations but not the library. She wants to know what sets the library apart.

The report runs on a tenant usage key (beta), which reads usage and estimated cost across organizations through the Analytics API. Unless the tenant locks **Tenant usage keys** on, an organization is excluded when either condition holds on its own **Config** page:

- **Tenant usage keys** is saved as off.
- **Analytics API** is saved as off, the tenant hasn't locked it on, and **Tenant usage keys** isn't saved as on.

What the organization itself saved is what counts. An **Analytics API** setting that is off only by default, or off from the tenant, excludes nothing. She should open the library's **Config** page and check the saved values of both settings.